**I'm writing the help text our internal tool shows on a Claude API 429. What's the full set of reasons I should cover?**

List five, all under status 429 (`rate_limit_error`):

1. The organization hit a rate limit.
2. It reached its usage tier's monthly spend cap. This one has no `retry-after` header and keeps failing until access resumes.
3. It reached a spend limit on the Claude Code workspace.
4. Usage increased sharply. Ramp limits can produce a 429 even while you're under your rate limits.
5. It used up its share of the time for compiling JSON output schemas, marked by the error code `schema_compilation_rate_limit_exceeded`.

Your tool can tell the spend cap from a rate limit by checking the error code.